**Bots, a triage agent and a trip planner on Claude Managed Agents**

Bots for Slack and Linear, an agent that triages for Sentry, a road trip planner, an MCP server and self-hosted sandbox variants are examples of the complete, runnable apps built on Claude Managed Agents, the agent runtime that Anthropic hosts. The cookbook directory `managed_agents` in anthropics/claude-cookbooks carries notebooks and points elsewhere for these apps. They are found in the anthropics/claude-quickstarts repository on GitHub, under claude-quickstarts/managed-agents.